**Auditing an old C library for memory bugs**

Oluwaseun maintains a file-parsing library written in C. He suspects it contains memory errors, but his attempts to paste files into a chat one at a time have produced scattered comments with no sense of what matters most.

The Claude Cookbook recipe "The vulnerability detection agent" (April 2026) offers a more organized approach, built on the Claude Agent SDK. Its vulnerability-discovery agent does three things. It threat-models a C target, working out where attacks could come from. It hunts memory-safety bugs using the built-in file tools. It triages what it finds into a structured report. Oluwaseun can follow the recipe, aim the agent at his own library as the C target, and work from the triaged report instead of a pile of chat replies.